**Labeling output with the Claude model that wrote it**

An application that tags each answer with its author model should not copy the ID from its own request once refusal fallbacks, a Claude Messages API beta, are enabled through `fallbacks`. After Claude Fable 5.2 declines, the message can come from the fallback model. The correct label is in the response body, and one `jq` expression extracts it from the top-level `model` field.

```bash
produced_by=$(echo "$response" | jq -r '.model')
```